`store.migrate_grant_to` in `compose.config.yaml` is the Docker Compose setting that names the database role your servers use, in a self-hosted Claude Managed Agents deployment where a separate role runs migrations. Its Kubernetes counterpart is `migrate.grantTo` in the server values file. The servers need privileges on new tables before they can start, so setting the value to their role is a step in every upgrade of such a deployment.